A reader who is new to Claude Managed Agents, Anthropic's hosted runtime for stateful agents, needs a first look at agents, environments, sessions, file mounts and the streaming event loop. The Managed Agents cookbooks in anthropics/claude-cookbooks introduce all of these through one task: taking a buggy package whose tests fail and getting the suite to green by doing, observing and fixing in a loop. The guided tutorials have no strict reading order, but the one built around this task is the entry point, and its file name is `CMA_iterate_fix_failing_tests.ipynb`.